**My dev machine is an ARM64 laptop on Windows 11 with Visual Studio 2022 Community. I believe that's enough for the Zoom Video SDK for Windows. Is it?**

Those three items all qualify under the requirements in the Zoom plugin's `video-sdk/windows` skill (Anthropic's knowledge-work-plugins repository). The skill accepts Windows 10 (1903 or later) or Windows 11, and x64, x86 or ARM64 architecture, with x64 being the recommended one. Visual Studio can be 2019 or 2022 in the Community, Professional or Enterprise edition.

Two further requirements are worth checking on your machine. You need Windows SDK 10.0.19041.0 or later, and if you're writing a C# application you also need .NET Framework 4.8 or later.